Moving from Anthropic-hosted to Azure-hosted Microsoft Foundry removes seven models from those that support automatic SDK retries after a refusal: every Claude Fable model, every Claude Mythos model, and Claude Opus 5.6. What remains on Azure hosting is Claude Haiku 5.5, Sonnet 5.5, Sonnet 5.6, Opus 5, and Opus 5.5, while Anthropic hosting keeps the same twelve as the Claude API. The retries come from client-side fallback, middleware in the Claude SDKs that is in beta on the Messages API under both hostings.